**XML tags around variables in generated prompt templates**

Templates from the Anthropic Console prompt generator, announced on May 20, 2024, often place variables between XML tags. Variables are input fields where custom data can be inserted. The tags follow the best practice of clearly delineating the different parts of a prompt. In Anthropic's code translation example, the longer and more ambiguous `{{CODE}}` variable is tagged, while the simple `{{LANGUAGE}}` variable sits inline:

```
Your task is to translate a piece of code from another programming language into Python.

Here is the code to translate:

<code>
{{CODE}}
</code>

The code is written in {{LANGUAGE}}.
```